**Surely the top-level numbers in `usage` are the grand total for a Claude API request? I can't see why I'd look deeper.**

That assumption breaks down for requests that run a server-side step. Compaction is one such step: when it runs, the Claude API itemizes its tokens under `usage.iterations`. A cost analysis that reads only the top-level counts for those requests is ignoring the place where that step's tokens are reported. The fix is to sum the entries in `usage.iterations` whenever the response includes that field, and use that sum in your token profile. If your service relies on compaction, check your logging code for this before trusting any per-request cost figure it produces.